`BetaRunnableTool.of` creates a tool for the beta tool runner in the Claude API's Java SDK from an input class and a lambda. The class carries `@JsonClassDescription`, and its fields carry `@JsonPropertyDescription`. `.addTool(...)` on the `MessageCreateParams` builder registers the tool, and the resulting `BetaToolRunner` is iterable.

```java
@JsonClassDescription("Search documents for relevant information")
static class SearchDocuments {
    @JsonPropertyDescription("Search query")
    public String query;
}

BetaRunnableTool searchDocuments = BetaRunnableTool.of(SearchDocuments.class, input ->
    BetaToolResultBlockParam.Content.ofBlocks(List.of(
        BetaToolResultBlockParam.Content.Block.ofText(
            BetaTextBlockParam.builder().text("...").build()))));
```

The parameters go to `client.beta().messages().toolRunner(...)`, and `for (BetaMessage message : runner)` walks through the messages.